**Prefill in the Claude Messages API**

A prefill is text that you write in an `assistant` message and place last in the `messages` array of a Claude Messages API request. Claude continues from that text. Its purpose is to set how a response starts, such as opening in a fixed format or skipping a preamble. Position defines it: an `assistant` message elsewhere in `messages` isn't a prefill. Only Claude 4.5 and earlier models that aren't retired on your platform accept one. In this Python list, the second message is the prefill:

```python
messages = [
    {"role": "user", "content": "What is Latin for ant? (A) Apoidea, (B) Rhopalocera, (C) Formicidae"},
    {"role": "assistant", "content": "The answer is ("},
]
```